Engineers at a bus-ticketing company want Claude's help while they write code. Their manager agrees on one condition: it has to go through the company's Google Cloud project, the way the planned rider-support features will.

Claude Code meets that condition. It can be used with a Google Cloud project through Claude Models on Google Cloud (Anthropic managed), where Anthropic runs the Claude API and Google Cloud handles access and billing. Setup steps and Claude Code's feature availability on this offering are at https://code.claude.com/docs/en/claude-models-on-google-cloud-anthropic-managed.

The same offering covers the product work. It provides the Messages API, the Models API and Claude Managed Agents. It also provides administration and compliance features: workspaces, user profiles, reporting and compliance APIs, encryption keys and data handling options.